**Data retention as the precondition for customer-managed keys**

With customer-managed encryption keys (CMEK), an organization keeps an encryption key in its own key management service and attaches it to a Claude workspace. A key needs a workspace that retains data, and that rule shows up in two places.

The first is an error. When an organization uses legacy zero data retention (Legacy ZDR) and someone tries to attach a key to a workspace that doesn't retain data, the attempt is refused with this message:

```text
CMEK keys can only be attached to workspaces in this organization that have inference data retention enabled.
```

The second is a missing control. A workspace's **Encryption key** setting exists only when the workspace retains data, so an administrator may find nothing to click at all. Both symptoms have one remedy: set the workspace to **Standard data retention**, and only then attach the key.

The workspace's **Encryption key** setting should not be confused with the **Encryption keys** section of the Claude Console. To bring that section into view, open the Data retention page and choose **Organization** in the dropdown menu at the top.

Once a key is attached, the choice stays with that workspace. A workspace's key can't be replaced, and attaching a second one produces a different refusal:

```text
This workspace already has a different external key attached.
```

An organization that needs a different key creates a new workspace for it.